**Claude asks permission when it wants to use my issue tracker connector. What's the difference between the buttons, and am I stuck if I pick the wrong one?**

Claude can ask for your approval before it uses one of a connector's tools, which are the actions it can take in the connected service. **Allow once** lets Claude continue with that call. **Always allow** skips the prompt for that tool from then on, and it applies to the tool you were asked about.

You aren't stuck with your answer. The choice can be changed later under the connector's tool permissions: go to your connectors at https://claude.ai/customize/connectors/yours, select the connector, and look under **Tool permissions**.